**Can I treat "sign out everywhere" as a suspension in Claude Enterprise? I figured it locks the account until we re-enable it.**

It doesn't lock anything. A member signed out through the Admin API's beta endpoint `POST /v1/organizations/users/{user_id}/sign_out` keeps their seat and role and can sign in again right away.

To keep someone out, you have two options. You can remove them from the Claude Enterprise organization. Or, if your organization requires single sign-on, you can disable their account in your identity provider, which stops new sign-ins but leaves them in your member list. If you choose removal and leave their identity provider account active, automatic provisioning can add them back at their next sign-in.